One trace per Claude request, holding the steps that the Anthropic SDK recorded next to those that the API recorded, is the result of enabling SDK tracing and API tracing together. Getting there takes the SDK setup in code plus the API setup in the Claude Console or Admin API, along with Admin permission. This combined OpenTelemetry setup is supported only on Claude Models on Google Cloud (Anthropic managed), Claude Platform on AWS, and the Claude API.